A birdwatching guide app has an agent pinned to `claude-sonnet-4-6`. The developer wants species pages revised automatically until they meet a checklist, and fears that this forces a model upgrade first.

Outcomes in Claude Managed Agents (beta), where a grader scores the agent's work against a rubric, support that model. The supported 4.x models are `claude-opus-4-8`, `claude-opus-4-7`, `claude-opus-4-6`, `claude-opus-4-5-20251101`, `claude-sonnet-4-6` and `claude-haiku-4-5-20251001`.

If the app switches later, outcomes also support these models:

- Fable: `claude-fable-5-2`, `claude-fable-5-1`, `claude-fable-5`
- Mythos: `claude-mythos-5-2`, `claude-mythos-5-1`, `claude-mythos-5`, `claude-mythos-preview`
- Opus: `claude-opus-5-6`, `claude-opus-5-5`, `claude-opus-5`
- Sonnet: `claude-sonnet-5-6`, `claude-sonnet-5-5`, `claude-sonnet-5`
- Haiku: `claude-haiku-5-5`

The developer can keep the current agent and send its session a `user.define_outcome` event with a description and a rubric.